The Fund Admin plugin for Claude, which covers fund administration and finance ops, includes six skills. In alphabetical order they are accrual-schedule, break-trace, gl-recon, nav-tieout, roll-forward and variance-commentary. In those names, "gl" refers to the general ledger and "nav" to a fund's net asset value.